**In the Admin Console I gave one group its own Claude Desktop announcement with just a title and body, yet it opens as a full-window dialog like the company-wide one. Why?**

The group inherited that setting. In the Admin Console for Claude Desktop on 3P, a group's `organizationAnnouncement` message keeps the organization's `id` and `placement` unless the group sets its own. If the organization uses `placement` `modal` (a dialog over the whole window), so does the group's message until you set `inline` (a card on the start screens) in the group.

The `id` matters too. With an `id` in effect, people who closed a message see it again only when that `id` changes, so give the group its own `id` if its message should be tracked separately.